**Questions from a developer wrapping the Claude Files and Skills APIs**

*Do these two APIs need an `anthropic-beta` header?*
Neither does, as both have left beta. Each request still carries `anthropic-version` (for example `2026-10-21`) and an API key, sent as `x-api-key` or as `Authorization: Bearer <key>`.

*My "download" function calls `GET /v1/files/{file_id}` and gets back a description of the file. Where is the file itself?*
That endpoint is GetFile, and metadata is what it is meant to return. The SDK makes this explicit by naming the method `retrieve_metadata`. The contents come from DownloadFile, one path segment deeper:

```http
GET /v1/files/{file_id}/content
```

*Which Files calls work without a file ID?*
Two of them, both on `/v1/files`. A `POST` there is UploadFile and a `GET` is ListFiles. Removing a file does need its ID, since DeleteFile is `DELETE /v1/files/{file_id}`.

*Can my wrapper treat skills the same way?*
At the top level the pattern matches. `POST /v1/skills` is CreateSkill and `GET /v1/skills` is ListSkills. With an ID attached, `GET /v1/skills/{skill_id}` is GetSkill, which returns the skill's details, and `DELETE /v1/skills/{skill_id}` is DeleteSkill.

*So one generic helper covers both resources?*
It covers four operations on each: add, list, inspect and delete. The helper can take `/v1/files` or `/v1/skills` as its base path and apply the same HTTP methods, although the routing is all that the two share by this reasoning, and each request body must be built for its own resource. File downloads need their own function for the `/content` path.